# Worked example: reviewing a proposal in Claude Docs with comments

Priya is reviewing a project proposal in Claude Docs on a Mac and wants to stay on the keyboard. Windows keys appear in parentheses.

**Leaving a note.** She selects a sentence about the schedule and presses Cmd+Option+M (Ctrl+Alt+M), which comments on the selection. In the comment box she types @ to mention the colleague who wrote the sentence, asks her question, and presses Shift+Return (Shift+Enter) to begin a second line. Plain Return would have posted the comment, which is why she holds Shift. When she is finished, she posts with Return (Enter); Cmd+Return (Ctrl+Enter) posts too.

**Changing her mind.** A second comment turns out to be unnecessary, so she presses Escape, the key that discards the draft or leaves the box.

**Reading what others wrote.** The comments shown beside the text come right before the text in keyboard order. Priya presses Escape to leave the text, then Tab until she reaches them. With focus on a comment, meaning that her key presses now go to it, the Down arrow takes her to the next comment and the Up arrow to the previous one. Return or Space (Enter or Space) opens the one she is on, and Escape closes it. Had her cursor been sitting at a comment in the text, Cmd+Option+M would have opened that comment directly.

**A final clean read.** To hide the comments she presses Option+Shift+C (Alt+Shift+C), and the same keys show them again. This shortcut needs focus on one of the doc's own controls, so she presses Escape from the text first.